Dmitri's logistics team runs a Model Context Protocol (MCP) server with thirty tools, and only the route-optimization tool is slow. He has put off adding fetch-later behavior because he assumes that every request must be converted and that partner clients must update on the same day.

SEP-1686, the MCP proposal created 2025-10-20 that introduced tasks for call-now, fetch-later execution, assumed neither. It allowed partial support, where a server supports tasks on some requests and not on others. Servers could implement support incrementally, starting with high-value request types. Clients could use tasks opportunistically where supported, and client and server updates needed no coordination.

Under that design, Dmitri could begin with the slow requests alone. The proposal documents the experimental `2025-11-25` feature, and the draft specification moves tasks to the `io.modelcontextprotocol/tasks` extension, so the current specification governs his implementation.